In a PHP back office for a photo studio, the code listens for session-level errors from a retouching-queue agent. One afternoon a lookup against the gallery MCP server fails, and that listener stays silent.

The agent authenticates with a workload authorization grant, the Claude Managed Agents beta (available by request) that lets an agent call an MCP server as itself via a `wag` credential. Where a failure appears depends on timing. Failures while connecting emit `session.error`. During a tool call, if Anthropic can't get a valid token or the MCP server rejects the token, the session emits an `agent.mcp_tool_result` event with `is_error` set.

Successful calls produce the same event type, so the code has to inspect the flag. PHP and Java name it `isError`, and C# and Go name it `IsError`. Sending the session another message tries again.